An interactive-fiction studio sells Claude-powered storytelling to three hundred independent game publishers through its own gateway. The studio tracks which publisher sent what in a private database, but Anthropic sees one organization. The founder fears that a single publisher's misuse could bring action against all of them.

User profiles, launched on October 20, 2026, address this arrangement. They let an organization tell Anthropic which of its end customers each API request is for. For a business that operates a platform or gateway, or resells API access, a safety enforcement action can then apply to one end customer instead of the whole organization.

Here each publisher is an end customer, so the studio would identify the publisher behind every request that its gateway forwards. The feature came with new `/v1/user_profiles` endpoints, which the SDK and the `ant` command-line tool supported at launch.